### Reading or replacing the IP allowlist from PHP

An administrator who wants to read the IP allowlist or replace it from PHP code needs a release of the Anthropic PHP SDK that supports those two operations. Support first came on 2026-12-09. That day's release also let PHP code reach the repositories and plugins endpoints for Claude Tag Bundles, and it brought three Admin API resources: Connectors, Connector Requests and Connector Request Blocks. The release in question was anthropic-sdk-php version 1.19.0.